**Rebuilding a day-by-day Claude usage report**

The legacy Usage and Cost API's daily report included empty days, but the beta Usage and Cost Analytics API returns no row where nothing was used. Collect rows by `starting_at` and insert zeros for gaps, leaving recent days unfilled since their data may still be pending. For chronological results, include `order_by=time&order=asc`, which this sample omits. Keep the old `group_by[]`, page with `limit=1000`, and set `time_bucket_width=1d`; in the Anthropic Python SDK the method is `client.beta.organization.analytics.usage.list`:

```python
client = anthropic.Anthropic()

daily = client.beta.organization.analytics.usage.list(
    starting_at="2026-09-01T00:00:00Z",
    ending_at="2026-09-08T00:00:00Z",
    time_bucket_width="1d",
    group_by=["model"],
    limit=1000,
)

for row in daily:
    print(row.starting_at, row.group.model, row.usage.total_tokens)
```